**Q: If I message Claude one-to-one in Slack, whose access does it use and who pays? I assumed it all went through the company's setup.**

A one-to-one DM with Claude Tag (Claude in Slack) runs on your account. The session uses your own claude.ai connectors, and usage bills to your seat. The work is attributed to you, with one exception: pull requests are authored by the Claude GitHub App.

Memory is also separate. What Claude does in a DM sits outside channel memory and workspace memory, so don't expect a DM conversation to add to what a channel remembers. The setup you were picturing, with admin-set connections and usage billed to the organization, is how a Slack channel with Claude works.